During live debugging or rapid iteration in Claude Code, a developer may want replies sooner and accept a higher price per token to get them. The feature for that tradeoff is fast mode, turned on with `/fast`, which runs a supported Opus or Fable model at up to 2.5x its usual speed. When keeping spending down is more important than low latency, the better choice is to toggle fast mode off.